**Which built-in Auto mode rules survive a custom managed list**

In Claude Desktop on 3P tasks and local Code sessions, built-in `soft_deny` rules survive a custom managed-settings `autoMode` list, because Claude Code merges in Claude Desktop's `environment`, `allow`, and `soft_deny` lists and Desktop's `soft_deny` list restores them. Built-in `hard_deny` rules can be replaced. A non-empty `allow` or `environment` list loses its built-in entries while keeping Claude Desktop's own, although versions before 6.6395.0 restored the built-in `environment` ones. All of this concerns lists that leave out `"$defaults"`, the entry that keeps the classifier's built-in rules.